An alert from a laundromat chain's machine-status chatbot says only that trace export broke, and the collector's access log has no matching entry. With three colleagues owning domains, certificates, and firewalls, the developer needs to know whom to call.

The Claude API distinguishes four network-level errors when it delivers OpenTelemetry spans to a destination (the configured OTLP endpoint). Hover over **Failing** in the Claude Console's **Delivery** column and match the text:

| Error | Likely cause |
| --- | --- |
| Invalid address | The hostname doesn't exist or doesn't resolve to a public IP address |
| Temporary DNS failure | The hostname's DNS lookup failed, for example on a DNS server error |
| TLS failure | A TLS problem, such as one with the endpoint's certificate |
| Connection failure | The API couldn't connect to the endpoint |

Each of the four is retried later, a limited number of times.